# Questions and answers: aliases and spelling in the Claude Code CLI

**Is `claude plugins` a typo for `claude plugin`?**
No. It is an alias, and both forms manage Claude Code plugins through subcommands, for instance `claude plugin install code-review@claude-plugins-official`.

**What does `claude rc` stand for?**
It is the short form of `claude remote-control`, which starts a Remote Control server so that Claude Code can be controlled from claude.ai or the Claude app. The command runs in server mode, meaning that no local interactive session opens. An example is `claude remote-control --name "My Project"`. Stopping the server is recoverable, since the sessions it was serving can be brought back afterward.

**Do `claude kill` and `claude stop` differ?**
Claude Code accepts either one to stop a background session, as in `claude stop 7c5dcf5d`.

**What happens with a real typo?**
Claude Code proposes the nearest subcommand and exits, and no session starts. Typing `claude udpate` prints `Did you mean claude update?`.

**My shell alias adds a flag. Will `daemon` subcommands still work?**
That depends on the flag. The `daemon` subcommands manage the background-session supervisor. With this alias they run normally:

```bash
alias claude='claude --dangerously-skip-permissions'
claude daemon status
```

The second line expands to `claude --dangerously-skip-permissions daemon status`, a form that Claude Code routes to `daemon`. Just two leading flags get this treatment: `--dangerously-skip-permissions` and `--allow-dangerously-skip-permissions`. When an alias places any other flag ahead of `daemon`, the subcommand does not run.